# Briefing: What the Law-Student `session` Skill Reads and Writes

**Subject.** The `session` skill belongs to the law-student plugin in Anthropic's claude-for-legal GitHub repository. It drills a student on N questions in one subject, by MBE questions, essays or flashcards, while tracking performance and updating the study plan. That tracking depends on three files in one directory:

```
~/.claude/plugins/config/claude-for-legal/law-student/CLAUDE.md
~/.claude/plugins/config/claude-for-legal/law-student/study-plan.yaml
~/.claude/plugins/config/claude-for-legal/law-student/session-history.yaml
```

**`CLAUDE.md`.** The skill loads this file before any questions are asked. It supplies the student's jurisdiction, exam format and weak subjects.

**`study-plan.yaml`, before the questions.** This file is loaded only if it exists. Inside it, `session_history` is the record of earlier sessions. The skill reads the entries for the current subject and tilts the choice of subtopics toward the ones that have given the student trouble.

**`study-plan.yaml`, after the questions.** When the session ends and this file exists, the results are appended to `session_history`. The shape of the entry follows the schema defined in the plugin's `study-plan` skill.

**`session-history.yaml`.** This is the fallback destination. If there is no `study-plan.yaml`, the skill writes the session results here instead.

**Effect of having a plan file.** The existence of `study-plan.yaml` matters at two points in a session. At the start it determines whether there is a `session_history` to weight subtopics by, and at the end it determines which of the two YAML files receives the results.